# Design note: two MCP exceptions and how they meet managed-mcp.json

A deployed `managed-mcp.json` file takes exclusive control of MCP servers in Claude Code. Administrators planning a rollout should know that two managed settings which both relax MCP restrictions treat this file in opposite ways.

**`allowClaudeInChromeWithManagedMcp` is an exception to the file itself.** On its own, `managed-mcp.json` stops the built-in Claude in Chrome server in terminal sessions. Setting this Boolean to `true` (it defaults to `false`) lets the server run next to the managed set, on Claude Code v2.1.282 or later. The denylist outranks it: if `deniedMcpServers` has an entry for `claude-in-chrome`, the server stays blocked in terminal sessions regardless.

**`allowedMcpConfigFlagServers` is an exception to a different control.** It addresses `disableSideloadFlags`, under which Claude Code exits when an app such as Xcode supplies MCP servers with the `--mcp-config` flag. Naming those servers in the list lets the app launch Claude Code without turning `disableSideloadFlags` off. It needs v2.1.359 or later, and that applies to the separate copy of Claude Code that Xcode runs. It does nothing against `managed-mcp.json`: where that file is deployed, Claude Code goes on rejecting the app's `--mcp-config` servers.

The consequence for planning is that Claude in Chrome can coexist with `managed-mcp.json`, while an app's `--mcp-config` servers can't. One side effect also belongs in the plan: when the app passes a server listed in `allowedMcpConfigFlagServers`, Claude Code skips whatever plugins were passed with the `--plugin-dir` flag.